**Add to your team** puts an organization's uploaded Claude desktop extension on the allowlist, the list of extensions that members of a Team or Enterprise organization may install. In **Organization settings > Connectors**, open the three-dot menu on the extension's row, select **See details**, and select **Add to your team**. Claude shows **Extension added to allowlist.** The step is needed when the allowlist is on. While the allowlist is off, members can already find the uploaded extension in the directory.